A bookkeeper who runs a one-person practice had built a small client-intake form with Claude and kept wondering whether she could request a change while looking at the form itself. Anthropic's Claude changelog addressed this on November 30, 2026, announcing a beta called "Ask Claude from inside an artifact." The feature lets a user ask Claude for changes without leaving the artifact. The changelog listed it under the Claude product, the Artifacts feature, and the Individual account type. Availability was limited at announcement: the beta was rolling out to some Pro, Max, and Ultra accounts, so holding one of those plans did not guarantee access. If her account was among those included, she could make her requests from the artifact; otherwise the beta had not yet reached her.